**Why is "Ask Your Org" starred in my Claude sidebar when I never starred it? Can I get it out of the way?**

You didn't do anything by accident. When enterprise search is enabled for a Team or Enterprise organization, its project, which searches your company's connected tools, is starred in users' sidebars by default. To unstar or hide it, click the "..." next to the project in the sidebar and select "Unstar". Removing the feature from users' accounts altogether is a different action: an Owner has to disable it for the whole organization.